**Okay, small thing, but I typed something between colons in the Claude Code prompt and got an emoji. Is that a feature, and can I switch it off?**

It is a feature. Emoji shortcode autocomplete came to the prompt input in Claude Code 2.1.217. A complete shortcode such as `:heart:` inserts ❤️, while a partial one such as `:hea` brings up suggestions. If you would rather not have it, the `emojiCompletionEnabled` setting disables emoji shortcode autocomplete.